**Q: A teammate told me every Rivet integration has to have the Zoom account ID in its `.env` file. Is that true?**

No. According to the Rivet SDK reference in the partner-built Zoom plugin for Claude, `RIVET_ACCOUNT_ID` is needed only for Server-to-Server (S2S) OAuth. It holds the account ID for S2S OAuth module clients, and the reference marks its requirement as "S2S only". An integration built on User OAuth does not need it.

If your module clients do use S2S OAuth, open the Zoom App Marketplace, select the Server-to-Server OAuth app, and take the account ID from App Credentials.

```env
RIVET_ACCOUNT_ID="..."
```